A test user who completes a single sign-on (SSO) login and arrives in the organization's Claude workspace shows that sign-in through Microsoft Entra ID is working. Organizations that turned on SCIM provisioning, which is limited to Enterprise plans and eligible Console organizations, have one more thing to confirm: after a provisioning cycle is triggered, people should show up in Claude's admin settings. These checks make up the verification step of Entra ID SSO setup.